**A contractor sent me a table of scores and costs comparing Claude setups. No logs, just the table. Can I act on it?**

Not yet. In a cost-reduction eval, each arm (one configuration under test) counts as evidence only when it comes with wiring receipts, meaning proof that the run was set up the way it claims. Ask the contractor for three things:

1. The model id recorded from the API response for each arm, not the one written in the config.
2. Confirmation that usage fields are present for every case, from an eval surface that reports them.
3. Confirmation that any auto-retry scoring, where a case passes if either attempt succeeds, was disabled.

If any receipt is missing, the table is not evidence.